The Low Stock table in the StockPilot weekly-report skill's template (Anthropic's anthropics/cwc-workshops repository) lists SKUs, or product identifiers, that are below their reorder point. It does not show them all: it is limited to the top 15 by urgency, with the lowest `days_cover` (days of cover) first. Its columns are SKU, On hand, Reorder pt, Days cover and Action.

```markdown
## Low Stock (below reorder point)
| SKU | On hand | Reorder pt | Days cover | Action |
...top 15 by urgency (lowest days_cover first)...
```